**Q: When I supply my own `instructions` for compaction on the Claude API, does my text get appended to Anthropic's summarization prompt?**

No. A custom `instructions` string replaces the default summarization prompt entirely. Compaction is the server-side summarize-and-continue edit, and once you pass `instructions`, your string is the summarization prompt.

A note such as "keep file paths" is therefore risky on its own, because it no longer sits on top of the default guidance. Write the string as a complete prompt that keeps the task-critical state the default would have kept. For a coding agent, that could mean asking for the goal, the work finished so far, the open problems and the file paths. Validate the change against your eval.